An office manager at a plumbing supply firm spends Mondays matching one spreadsheet against another and stitching five people's updates into one document. He asks what kind of work people most often bring to an AI agent, and whether his chores count.

They fall into the biggest group Anthropic found. In its sample of Claude Cowork sessions from May 11–31, 2026, the largest category was "business process and operations," at 33.4% of sampled sessions. Anthropic's examples were pulling scattered updates into a single report, building onboarding checklists and reconciling spreadsheets. The company said the size made sense because business operations tasks span many different roles. People in finance, HR and administrative jobs, for example, are all likely to use Claude Cowork for them. Anthropic also noted that its 20-category taxonomy has no standalone categories for marketing, finance or HR, which likely contributes to the large share.